**The session-level `stop_reason` as the budget signal**

The session-level `stop_reason` is the value to check when deciding whether a Claude Managed Agents (beta) session paused at its budget, the hard cap on its spend. Thread-level events can say something different. If a thread's final request both crosses the cap and completes its turn, that thread reports `end_turn` on its own `session.thread_status_idle` event, while the session still reports `budget_reached`.